Team lead Fatima copied an example into her company's repository and rewrote the agent's instructions. She worries that rerunning the setup will leave her with two agents, and she is unsure whether a generated file belongs in version control.

The example is the self-hosted Docker demo from Anthropic's claude-quickstarts repository. Editing the agent's file, `agents/sandbox-demo.md`, and running `ant apply` again publishes a new version of the same agent. It avoids a duplicate because `claude-lock.json`, the lockfile written by `ant apply`, remembers which resources the files became.

On version control, the two cases differ. The claude-quickstarts repository ignores `claude-lock.json`, since every reader creates their own resources. For a project of one's own, the demo's README advises committing it. Fatima's repository is such a project, so she commits the lockfile.